**Q: How do I make an argument on my MCP prompt optional in Python, and how do I force people to supply one?**

Both come down to default values. In the MCP Python SDK, each parameter of a function decorated with `@mcp.prompt()` becomes an argument that people fill in when the prompt runs. Give a parameter a default value and people can leave that argument out. Leave it without a default and the person running the prompt must supply it.

```python
@mcp.prompt()
def book_team_meeting(day: str) -> str:
    """Book the team meeting. Give the day as a date like 2027-03-01."""
    return f"Find an available room for eight people at 9:00 a.m. on {day}."
```

A meeting date has no sensible default, so `day` has none here, and a date is required every time.